**Amazon Bedrock is the one exception for the earlier computer tool**

Where a computer use agent runs decides whether its Claude Opus 5 tool declaration survives a move to Claude Fable 5.2. Amazon Bedrock is the only platform on which Claude Fable 5.2 doesn't return a 400 error for `computer_20251124`. An agent on the Claude API or any other platform gets that error and needs two edits: rework the agent loop for the computer use toolset, and replace the old declaration with `computer_toolset_20260801`.